Marcus, who manages devices at a game studio, notices that a contractor signed in to the Claude app with his own company's Claude Console account and it worked, even though the studio's profile lists only the studio's organization. Marcus wants the list to be binding.

In Claude Desktop on 3P, the boolean key `enforceConsoleSignInOrgList` (since version 5.11492.0) does that: only organizations in the Required organization list can sign in with Claude Console. It applies where the profile sets `forceLoginOrgUUID` and uses Claude Console sign-in with the Anthropic (Claude API) provider.

The key can be set only in an MDM profile. The local configuration file cannot hold it, Claude Desktop ignores it in a bootstrap server's response, and it is not available in the Admin Console. Before turning it on, Marcus adds the studio's Claude Console organization ID to the list and updates all devices.